**Twelve months: when a good standing confirmation goes stale**

Twelve months is the age past which a good standing confirmation is treated as stale by the entity-compliance skill in Anthropic's claude-for-legal repository, which suggests refreshing it, particularly ahead of expected M&A or financing. Entities with no confirmation on record get a separate flag, because a deal might call for a good standing certificate on short notice while the entity's standing is unknown. Both checks look at the tracker's `confirmed_good_standing` date and appear under good standing gaps in the health audit, run with `/corporate-legal:entity-compliance --audit`.